**Turning a free-text plan into task dictionaries**

The planning model in the Claude Cookbook's orchestrator-workers recipe answers with plain text, while the Python code needs a list that it can loop over. The reply is therefore split into two XML sections, one with the model's analysis and one with the subtasks, and the second is converted into dictionaries that carry a `type` and a `description`.

```python
analysis = extract_xml(orchestrator_response, "analysis")
tasks_xml = extract_xml(orchestrator_response, "tasks")
tasks = parse_tasks(tasks_xml)
```

The splitting is done by the regex helper `extract_xml`, and the conversion by `parse_tasks`.